Sessions that stay queued on a static set of Claude Code self-hosted runners call for different fixes depending on whether idle sessions occupy the slots. Where some sessions have been idle longer than your chosen limit, for example more than `1800` seconds against a 30-minute limit, start the runners with `--release-idle-session-min`. Where none has, either add runners or use `--kill-session-after-min` to cover sessions that never go idle. The per-session idle times come from the Prometheus metric `claude_code_self_hosted_runner_session_idle_seconds`. Self-hosted environments are available in public beta to Team and Enterprise plans.